**Default connections from Claude Desktop on 3P to Anthropic**

Claude Desktop on third-party (3P) contacts Anthropic by default in these ways:

- It sends a small amount of operational telemetry, made up of crash reports and product analytics.
- It checks for updates.
- It fetches the published model catalog.
- In Code sessions, Claude Code checks each domain it fetches with Anthropic.

Anthropic uses the telemetry to diagnose issues and improve the product. These connections are active unless an administrator turns them off.